**I'm new to sales engineering and looking at Reprise on the Claude marketplace. My impression is that its demos only work if I'm on a call presenting them myself. Is that right?**

No, presenting on a call is one of two uses that the Reprise plugin's listing describes. The wording is: "Use your demos live on a call or share externally with an AI-powered avatar tour guide." So a demo built with Reprise can be shown live during a call, or it can be shared outside your company, in which case the listing says an AI-powered avatar acts as the tour guide. The demos in question are the interactive product demos that Reprise says it creates by injecting demo data and capturing screens.